**I set `keybindingFlavor` a while ago to get readline-style word editing in Claude Code. Do I still need it? And can I move those word shortcuts to other keys in my keybindings file?**

No on both counts. In Claude Code v2.1.261 and later, the readline word-boundary conventions apply on their own: `Alt+B`, `Alt+F`, `Alt+D`, `Option+Delete`, and `Ctrl+Backspace` stop at punctuation, while `Ctrl+W` deletes back to whitespace. The `keybindingFlavor` setting, which switched these conventions on in earlier versions, is deprecated and has no effect.

Remapping isn't possible either. The keybindings configuration file has no actions for these shortcuts, which leaves nothing to assign a different key to.